**Our Claude setup is the Anthropic managed one on Google Cloud. What URL and auth do I use to read an external key config there?**

On Google Cloud (Anthropic managed), the request goes to `claude.googleapis.com`, and the Bearer token comes from gcloud's application default credentials:

```bash
curl https://claude.googleapis.com/v1/projects/$ANTHROPIC_GOOGLE_CLOUD_PROJECT/locations/global/claudeOrganization/invoke/v1/organizations/external_keys/$EXTERNAL_KEY_ID \
    -H 'anthropic-version: 2026-10-21' \
    -H "Authorization: Bearer $(gcloud auth application-default print-access-token)"
```

The URL names your project through `$ANTHROPIC_GOOGLE_CLOUD_PROJECT` and uses the `global` location. After `claudeOrganization/invoke` comes the path of the Claude API's Get External Key endpoint, `/v1/organizations/external_keys/$EXTERNAL_KEY_ID`. That endpoint retrieves a single CMEK external key config in your organization by ID and returns it as an `ExternalKey` object.